**Q: Where does retained Claude data end up if my SaaS company turns on Enterprise Frontier Safeguards for the customers we serve from Google Cloud?**

It ends up in your own project. With Enterprise Frontier Safeguards (EFS) on Claude models on Google Cloud (Google managed), retained prompts and responses are stored in a Cloud Storage bucket that belongs to you.

A company that serves Claude to its own customers from a Google Cloud project counts as a "platform," and those customers are its "end customers." A platform can offer EFS to them. The feature is in beta, and Google Cloud labels that same stage Preview, so the two words describe one release status.